Bash and the text editor are typical companions to Claude's computer use toolset, declared like this in the Python SDK:

```python
tools=[
    {"type": "computer_toolset_20260801"},
    {"type": "text_editor_20250728", "name": "str_replace_based_edit_tool"},
    {"type": "bash_20250124", "name": "bash"},
]
```

The sample agent loop was written for the first entry alone and regards a turn as finished when none of its calls were answered. A turn containing only a `bash` call would therefore look like task completion. Every declared tool's `tool_use` blocks need dispatching in the same pass, because only computer use member calls are handled by the sample's helper, `process_tool_calls`.